A `tool_result` block with `truncated` set to `true` in a Claude Compliance API local session transcript can mean that non-text items were removed from the result. Web search results and code execution tool output are examples. All such items in the result collapse into one entry reading `[N non-text item(s) not shown]`. The matching tool call is still returned, so the search query or the code remains readable in its `input`. These transcripts cover sessions on users' machines and are available to Claude Enterprise organizations.